**Q: Our company signs in through Microsoft Entra ID, and we'd like the Claude apps gateway to key people on `oid`. Is there a way to do that, or are we stuck with `sub`?**

There is a setting for it. Claude Code 2.1.312 added `oidc.user_id_claim` to the Claude apps gateway. It makes the gateway identify people by an id_token claim other than `sub`. A claim is a named field in the id_token that your identity provider issues at sign-in. The Claude Code changelog gives Microsoft Entra ID's `oid` as its example of such a claim, so your case is the one it names: use `oidc.user_id_claim` to select `oid`, and the gateway identifies each person by that claim instead of `sub`.